**Async tools FAQ: setup and naming questions for the Claude Messages API**

*Do I have to rewrite my tool's definition to make it async?*
No. The name, description and `input_schema` stay as they are. A call becomes async through the way you answer it: you return a `tool_result` block with `status: "running"` immediately, and you send a second `tool_result` block for the same call once you have the outcome.

*Which beta header turns the feature on?*
Async tools have no beta header of their own. The one addition to the request is the wait tool, which you must list in `tools`:

```json
{ "type": "wait_20261101", "name": "wait" }
```

*My Python code already uses `AsyncAnthropic`. Am I using async tools?*
No. `AsyncAnthropic` and the `@beta_async_tool` decorator are about async functions in your own program. They share a word with async tools but have nothing to do with sending a slow tool's result later.

*Can I ask the API for a list of calls that are still running?*
There is no such report. The API works out a call's state solely by reading the conversation that you send, so the list of open calls has to live in your application.

*Will the API give up on a call that runs too long?*
It measures no timeout for these calls.

*Should every tool work this way?*
Tools that return in seconds are simpler with an ordinary result. Delivering a result later usually adds one more request and one more response. The feature is meant for custom tools that take minutes.